The `ant` CLI includes a ready-made worker for self-hosted Claude Managed Agents environments, where tools execute on infrastructure you control. Its toolset is fixed at six built-in tools: `bash`, `read`, `write`, `edit`, `glob` and `grep`. Export the environment key, then start polling. Custom tools cannot be served this way and call for the SDK worker.

```sh
export ANTHROPIC_ENVIRONMENT_KEY=sk-ant-oat01-...
ant beta:worker poll --environment-id env_... --workdir /workspace
```